"One that discriminates beats three that don't" is the principle behind a math check limited to between one and three items. Format follows the type of standard. For application, students write a constructed response showing approach and reasoning. For procedural work, constructed response is primary and no more than one item can be multiple choice. For conceptual understanding, any of multiple choice, multiple select or constructed response is allowed, picked for exposing understanding instead of computation. These are Claude's instructions in the math reference of Anthropic's `k12-check-for-understanding` skill.